A trial coordinator screening candidates must show the principal investigator what was found in each note and what went wrong. She worries that a bad value could slip into her table unnoticed.

The report from the clinical-note-extract skill, part of the healthcare plugin in Anthropic's anthropics/healthcare repository, has one row per (note, field):

```
note_id | field | value | presence/temporality/experiencer | span | check
```

The middle column holds the three assertion axes, and `span` is the quoted note text. Below the rows comes a completion summary counting fields requested, populated and null. For each `check.kind`, it shows what passed versus what was flagged, and it names any terminology `via` (the coding lookup) that lacked a connector. The skill tells Claude never to let a failed check or unverified span pass silently, which addresses the coordinator's concern.